**List Memory Versions URL on Google Cloud (Anthropic managed)**

List Memory Versions on Google Cloud (Anthropic managed) is served from the host `claude.googleapis.com`. This beta endpoint returns a memory store's version history, and its URL path contains the Google Cloud project, the location `global` and the workspace ID, followed by `/invoke` and the path `/v1/memory_stores/$MEMORY_STORE_ID/memory_versions`. The variables below stand for the project, the workspace and the store.

```
https://claude.googleapis.com/v1/projects/$ANTHROPIC_GOOGLE_CLOUD_PROJECT/locations/global/workspaces/$ANTHROPIC_GOOGLE_CLOUD_WORKSPACE_ID/invoke/v1/memory_stores/$MEMORY_STORE_ID/memory_versions
```